**Two pairings built on skills**

Before each release, Beatriz asks Claude Code for three reviews in a row, covering security, performance, and style, and the conversation fills with intermediate output. Her CLAUDE.md, the file loaded every session, has also swollen with a long API style guide.

Both problems have a pattern involving skills, which are markdown files of knowledge or workflows loaded on demand.

In **Skill + Subagent**, a skill spawns subagents, isolated workers with their own context, for parallel work. An `/audit` skill can kick off security, performance, and style subagents that work separately from her main conversation.

In **CLAUDE.md + Skills**, CLAUDE.md keeps the always-on rules while skills hold reference material. Beatriz can cut the CLAUDE.md entry down to "follow our API conventions" and move the full API style guide into a skill that loads when needed.